**Q: How did people build long-running MCP tools before tasks existed? I've inherited a server with start/status/result tools and want to understand the pattern.**

That layout matches a workaround described in SEP-1686, the Model Context Protocol (MCP) tasks proposal created on 2025-10-20. In its example, a server splits one `long_running_tool` into three separate tools:

1. `start_long_running_tool` starts the work and returns a tracking token of some kind, such as a job ID.
2. `get_long_running_tool_status(token)` accepts that token and returns the current status, telling the caller that the operation is still ongoing.
3. `get_long_running_tool_result(token)` accepts the token and returns the result, if it is available.

SEP-1686 presented this as a compromise: it leaves polling to the agent, which the proposal called unnecessarily expensive and inconsistent.